Someone who wants Claude's help with researching accounts and contacts, getting ready for calls, and writing personalized outreach for email, LinkedIn, and phone can find a plugin aimed at that work in the Claude marketplace on claude.com. The plugin is called Common Room, and its listing pitches it with the line "Turn Common Room into your GTM copilot," GTM being short for go-to-market.